An overnight batch, a scheduled job, or a CI pipeline running Claude Code can stall if Claude stops to request permission while nobody is present to answer. The remedy is a mode that turns each would-be prompt into an automatic denial so the run continues, while file reads inside the working directories and pre-approved tools keep working. For unattended runs like these, the permission mode that fits is Don't ask.